Batch processing lowers Claude API costs, and a team considering it will want to know what portion of its spend is batched today. The cost report of the Usage and Cost Analytics API, `GET /v1/organizations/analytics/cost`, provides that portion once the read is grouped by one extra dimension, written `group_by[]=service_tier`. Teams in a Claude Enterprise organization cannot take this measurement, since splitting by service tier is not offered to them.